Before writing any code, a platform engineer at a hotel group fills out an access request. She is building a release tool that checks, and sometimes changes, which GitHub repositories Claude can use from Slack, and the form asks exactly which credentials she needs.

Her tool will manage the repositories of a Claude Tag Bundle, which gives Claude repository access wherever it is attached in Slack. Beyond the general prerequisites of the Claude Tag API (beta, Claude Enterprise organizations only), her request should cover:

- An Enterprise Admin API key, which goes in the `ANTHROPIC_API_KEY` variable.
- The `read:claude_tag` scope on that key, for reading the Bundle's write access and read-only lists.
- The `write:claude_tag` scope, for changing those lists.

She also has to find the Bundle's ID, which begins with `capp_`. Both the read call and the update call take it.